`dontAsk` is a Claude Code permission mode, selected with `--permission-mode dontAsk`, under which every call that would otherwise raise a permission prompt is denied. It is useful for locked-down CI runs of `claude -p`. Two exceptions apply. A mod you installed can still approve some of the calls that would be denied. And while most calls covered by your `--allowedTools` entries (the tools you pre-approve) still run, some are denied anyway.

```bash
claude -p "Run the test suite and fix any failures" \
  --permission-mode dontAsk --allowedTools "Bash,Read,Edit,Write"
```